**When the new model talks too much or sounds different**

A paramedic studying for a recertification exam switched Claude models after a deprecation. She finds the new replies longer than she wants and more formal in tone than she is used to, and she assumes she has to live with it.

She can change this. When a new Claude model is more or less talkative than a user prefers, or has a different tone, its behavior can be shaped at three levels: within a conversation, within a project, or across the entire account. The tools are Claude's personalization strategies: memory, past-chat search, and projects with custom instructions and context. Anthropic describes using them as a way of giving feedback to the new model.

For one study session she can ask for briefer, friendlier answers in the chat. For all her exam preparation, she can put that request in a project's custom instructions.